**Q: Claude Code's auto mode keeps blocking writes to our team bucket. Do I really have to write the whole environment config by hand?**

No. Run `/auto-mode-setup` in Claude Code and it drafts the entries for you. Auto mode routes tool calls through a classifier, and the `autoMode.environment` setting tells that classifier which repos, buckets, and domains your organization trusts. The command builds a draft of those entries from your project and your recent sessions in it, and it sometimes drafts rule entries too.

If you accept the draft, Claude Code writes it to `~/.claude/settings.json`. To see the result, run this afterwards:

```bash
claude auto-mode config
```

The command has a minimum Claude Code version that depends on your plan, so update if it's missing.